**Q: Can I stop Microsoft 365 sign-in in Claude Desktop from falling back to the browser? And is it safe to push that out while some devices are on older versions?**

Set `microsoftAuthBroker` to `required`, an option that Claude Desktop v1.49585.0 (2026-09-08) added for third-party (3P) deployments. Sign-in then fails when the OS sign-in broker is unavailable instead of switching to the browser, so the broker always holds the refresh token. The option also removes the token cache that an earlier browser sign-in left on disk.

Hold off on a mixed fleet. Versions before v1.49585.0 treat `required` as `disabled`, which means browser sign-in only, the opposite of what you want. Set it once every device is on v1.49585.0 or later.